**Q: I've built parameters for several prompts. How do I label each one and send them to Claude as one batch from Rust?**

Wrap each `BatchCreateRequestParams` in a `BatchCreateRequest` that carries a custom ID, a label you choose for that entry. Then pass the whole collection to `create` on the Message Batches handle of the Claude API Rust SDK:

```rust
let requests = [("request-1", "Summarize Hamlet"), ("request-2", "Summarize Macbeth")].map(|(id, prompt)| {
    let params = BatchCreateRequestParams::builder()
        .model("claude-opus-5-6")
        .messages([MessageParam::user(prompt)])
        .max_tokens(16000)
        .build();
    BatchCreateRequest::builder().custom_id(id).params(params).build()
});
let batches = client.messages().batches();
let mut batch = batches.create(requests).await?;
```

The value that comes back is the batch itself, with fields such as `batch.id` and `batch.processing_status`. The answers are read separately, after processing ends.